A birdwatching app's developer upgrades `@anthropic-ai/sdk` to version 1.0.0 and braces for a wall of compiler errors. Only one appears, on the line that places a plumage reference chart, an image, in a message with the `system` role.

The Anthropic TypeScript SDK v1 turned `MessageParam` from one interface into `UserMessageParam | AssistantMessageParam | SystemMessageParam`. Only the types changed, and a literal that names its role type-checks as it did, which is why most code compiles untouched:

```typescript
const message: Anthropic.MessageParam = { role: "user", content: "Hello, Claude" };
```

The system type differs from the other two. Its `content` is a string or text blocks, plus `tool_addition` and `tool_removal` blocks in `beta`, so an image block there no longer compiles. The developer keeps the written instructions in the system message and sends the chart in a `user` message.